Guests at a hotel chain chat with a concierge assistant built on Claude Opus 5.5. The app has a "hurry up" button that makes replies come faster for the rest of the chat. The developer notices that the turn right after someone taps it stops benefiting from the cached conversation.

The button turns on fast mode by adding `speed: "fast"` to the request, a setting available on Claude Fable 5.2 and Claude Opus 5.5. Prompt caching lowers spend on context that repeats between requests, but a conversation that changes its `speed` setting partway through misses the prompt cache. To avoid that miss, the app should choose the speed when the chat starts and keep it unchanged until the chat ends. Fast mode itself costs twice the standard token prices, in return for up to 2.5x higher output tokens per second.